**I already have a custom tool called `screenshot`. I assumed tool names must be unique, so do I rename it before adding Claude's browser tool?**

Renaming isn't necessary. A custom tool, or a member of the computer toolset, may have the same name as a member of the browser use tool (`browser_toolset_20260801`), and `screenshot` is a typical case. The `toolset_name` field on Claude's calls tells them apart: a browser call's `tool_use` block carries `"toolset_name": "browser"`. Have your dispatcher check that field along with `name`.

Two restrictions do apply to the `tools` array. A request may hold only one browser toolset entry, and no other entry may be named `browser`. A custom tool with that particular name does need a new one.